**`/model` on Bedrock and Vertex in Claude Code**

The `/model` command in Claude Code listed more choices on Bedrock and Vertex after version 2.1.345 (December 10, 2026). Where a model version was pinned with a setting such as `ANTHROPIC_DEFAULT_OPUS_MODEL`, `/model` also showed versions older than the pinned one. Anyone who prefers to control the entries can use `modelPicker` to set their own list.